**How do I tell which of my HTTP mocks need extra setup on `anthropic` Python SDK 1.x and which just need a rename?**

Look at how each mock intercepts traffic. SDK 1.x sends requests through `httpx2`, the maintained fork of `httpx`.

Tools that patch `httpx`, such as `respx`, `pytest-httpx` and `vcrpy`, silently stop seeing SDK requests. They need `httpx2.alias_httpx()` run early, before they or `httpx` are imported. Under pytest, that means an early plugin.

Transport-level fakes supply a fake transport to a client instead of patching anything. They need only the import swap to `httpx2`:

```python
import httpx2

def handler(request: httpx2.Request) -> httpx2.Response: ...

http_client = httpx2.Client(transport=httpx2.MockTransport(handler))
```

A suite that mixes the two styles needs the early alias because of its patching tools.